Emptying an allow list and leaving it unset meant opposite things after 2026-12-29 for two settings in third-party (3P) Claude Desktop deployments. In v20.10192.0, deleting the final entry in Setup or the admin console permitted nothing, and choosing Not set permitted everything. The two lists concerned were `allowedPluginMcpServers` and `allowedWorkspaceFolders`.